**Q: Upgrading a service from Claude Opus 4.1 to Claude Fable 5.2. Anything to fix in how we handle stop reasons and tool arguments?**

Yes, on both counts, and the same holds for Opus models earlier than 4.1. A stop reason tells your code why a Messages API response ended. Add handling for two of them: `refusal` and `model_context_window_exceeded`.

Next, look for places that compare a tool call's string parameters against an exact value, such as a check that a parameter equals a known command name. Allow for trailing newlines in those comparisons when the calls come from `claude-fable-5-2`. The steps for Claude Opus 4.5, 4.6, and 4.7 or earlier also apply to you, including parsing tool input with a standard JSON parser.